**Updating a Claude Managed Agents session on Amazon Bedrock**

A Managed Agents session on Amazon Bedrock can be modified after it has been created. The Update Session endpoint handles this: `POST /anthropic/v1/sessions/{session_id}`, where the path parameter `session_id` is the unique identifier of the session being changed. The feature is in beta, and requests carry the header `anthropic-beta: managed-agents-2026-04-01`. A successful call returns a `BetaManagedAgentsBedrockSession` object, which represents the session.

The body has four parameters, all optional: `agent`, `budget`, `metadata` and `title`.

The `agent` parameter updates the agent's configuration, within narrow limits. Only `tools` and `mcp_servers` can change mid-session, so other settings, such as the model or the system prompt, cannot be altered this way. The session must not be running when the agent configuration is updated. A null `agent` counts the same as leaving the parameter out.

The `budget` parameter is the spend ceiling enforced on the session. An object replaces the budget of a session that was created with one, `null` removes it, and omitting the field keeps it. Two moves are impossible: a session that started without a budget cannot be given one, and a budget that has been removed cannot be put back. Budget changes are accepted until the session is terminated.

The `title` parameter is a label for people to read, from 1 to 500 characters long. A null title changes nothing. The `metadata` parameter carries changes to individual metadata keys.